**Sharing one options object across our Bedrock, Foundry and Vertex clients**

*In TypeScript we spread the same auth options into each platform client. Also, `client.authToken` no longer holds our Bedrock key.*

Give each client only its platform's credentials. In the v1 TypeScript platform SDKs for Claude, the AWS, Bedrock, and Foundry clients and `AnthropicVertex` throw an `AnthropicError` for a credential option that they don't authenticate with, as `AnthropicGoogleCloud` already did. Each constructor's doc comment lists the options it rejects.

The Bedrock key moved: `AnthropicBedrock` now keeps it in `client.apiKey`, where v0 used `client.authToken`. Check your shared object for `apiKey: null` too. On the AWS and Bedrock clients that value now clears the key, so the client signs with AWS credentials.